# Decision record: rejecting a client-side definition store for Claude API tool search

**Context.** Our agent uses the Claude API's tool search tool, available on Claude 4.5 and later models, so that Claude finds tools on demand. Most of our tools are deferred, meaning they are ordinary definitions with one additional top-level field beside `name`, `description` and `input_schema`:

```json
{
  "name": "get_weather",
  "description": "Get current weather for a location",
  "input_schema": {
    "type": "object",
    "properties": { "location": { "type": "string" } },
    "required": ["location"]
  },
  "defer_loading": true
}
```

**Proposal.** Keep deferred definitions in a local store, leave them out of requests, watch responses for `tool_reference` blocks (pointers to discovered tools), and paste in each full definition ourselves.

**Decision.** Rejected, for three reasons.

First, the definitions cannot be left out. `defer_loading: true` governs what enters Claude's context window, not what the client transmits. Every request carries the complete definition of every tool in `tools`, deferred ones included, because the API needs them on its servers to run the search and to expand references.

Second, the pasting step duplicates work the platform already does. The API turns each `tool_reference` into a full definition automatically before Claude sees it. The only condition is that `tools` contains every matching definition.

Third, the context saving that the proposal wanted already exists. The API leaves deferred tools out of the system-prompt prefix. A tool such as `get_weather` reaches Claude only after a search discovers it, at which point the API appends a `tool_reference` block inline in the conversation and expands it there.

**Consequences.** Request bodies continue to include the whole catalog. We write no expansion code, and we mark a tool for on-demand loading by adding the single `defer_loading` field.